**If I fork a thread over to another team's channel, what will the people there see?**

They see a new top-level message from Claude. When you run the `!fork` command in Claude Tag (Claude in Slack), Claude posts that message in the channel where the new thread lives. It contains a link back to the original thread and carries the prompt you wrote. Claude then continues the conversation in the replies under that message.

Suppose you send this from a public-channel thread that Claude is part of:

```text
@Claude !fork #mobile check whether this crash affects the app
```

Members of #mobile get a top-level message carrying that prompt and the link, with Claude's work in its replies. If you leave the channel out, the same kind of message appears in your current channel.